**Is there an official Claude Code slash command that commits my work, pushes it and opens a PR? Where would I find it?**

Yes, it is called `/commit-push-pr`. It belongs to the Commit Commands plugin (`commit-commands`), which lives in Anthropic's GitHub repository anthropics/claude-plugins-official. The file that defines the command is `plugins/commit-commands/commands/commit-push-pr.md`, and its frontmatter, the settings block at the top of the file, summarizes it in one line:

```
description: Commit, push, and open a PR
```

The plugin's README describes `/commit-push-pr` as a complete workflow command that commits, pushes and creates a pull request in one step. The same plugin also offers `/commit`, which creates a git commit with an automatically generated message.